**Q: About ten seconds into each run of the claude-quickstarts `openshell/` demo, my worker logs `stream disconnected; reconnecting`. Things seem to finish fine, so I believe it's harmless. Am I right?**

You are. NVIDIA OpenShell closes a sandbox's open connections whenever it loads a policy. It does that once about 10s after every start, and you see the same thing right after `openshell policy update`. The matching entry in `openshell logs` looks like this:

```
DENIED api.anthropic.com:443 [reason:L7 tunnel closed before inspection because policy changed ...]
```

The demo's runbook lists this as expected behavior. The worker reconnects its event stream and picks up any tool call that it missed while the connection was down.